The train entered a tunnel, the laptop lost its connection, and `terraform apply` died while creating a workspace for a climbing gym's booking assistant. Back online, the developer's first instinct is to run the apply again.

With the Anthropic Terraform provider (`anthropics/anthropic`), a check comes first. A dropped connection, a server error or an interrupted apply can leave an object that exists on Claude Platform but is missing from Terraform state, the record of what Terraform manages. Applying again without importing it can create a duplicate or fail.

The developer looks for the workspace. If it exists, an `import` block with its ID brings it into state:

```hcl
import {
  to = anthropic_workspace.booking
  id = "wrkspc_01AbCdEf23GhIj"
}
```

Each resource's reference page on the Terraform Registry shows its import ID. `terraform plan` checks the result, and `terraform apply` finishes the import.